An organization that wants its people to ask Claude about Outlook mail, SharePoint documents, OneDrive files, or Teams content sets up the Microsoft 365 connector. Having Claude send an email or update a file for someone depends on one more condition: the connector's write tools, the ones that change content instead of reading it, have to be on. Both the asking and the changing come through the same Microsoft 365 connector.